Each time a reviewer flags a mistake, an insurance operations lead finds that her agent's instructions gain another one-off exception, yet similar mistakes keep coming back. Cainex met the same problem. Its agent reads medical records and generates codes that direct hospital billing, and Claude Code revises the agent's instructions based on auditors' corrections. In "The Claude Code guide for startups" (August 20, 2026), co-founder and CTO Uriah Israel said the first version of this self-improvement loop overfitted: "It would 'fix' things by encoding the specific case, and we were accumulating patches instead of getting smarter." Cainex made two changes. It forced general principles, and it capped how many specifics can enter a change at all. Israel stated the rule Cainex enforces as "fix the principle, not the example."